**Two records for one sign-out, with different IDs. Is the Compliance API Activity Feed duplicating events?**

Not by accident. Sign-outs, sign-ins and certain setting changes get a single record at the parent organization level. On top of that original, the Activity Feed (`GET /v1/compliance/activities`) writes a copy for every linked organization the event applies to.

Each copy is a distinct entry. It carries its own `id`, different from the original's, and its `organization_id` names the linked organization that received it. So if your store combines results from several keys, one sign-out can show up as an original plus copies, and deduplicating on `id` will leave all of them in place, since no two share that value.